Out of the box, a self-hosted Claude Managed Agents server takes API requests only from the machine it runs on, because it listens on `127.0.0.1:8400`. To have it listen on a different address or port, set `server.addr`. The other two listeners stay closed until enabled individually: one exposes Prometheus metrics, and the other serves the egress gateway, an optional proxy between your sandboxes and the internet.